`Tunnel`, part of the MCP tunnels beta in the Anthropic Go SDK, gained a `transport` object in version 1.77.0 (2026-09-30). That object is read-only. The same version changed the create response so that it returned the relay `token`, which is a one-time token. Both changes belong to the beta.